**An SSH error on hotel Wi-Fi**

Jun, a sales engineer traveling for a demo, opens Claude Desktop in his hotel room and tries to reach the demo server. A card appears with the title "Check your network or VPN and try again, or quit and reopen Claude". At the office, the same connection worked.

This card belongs to the "Host needs the OpenSSH client" errors in Claude Desktop SSH remote sessions. The built-in SSH client made the connection, but the host needs the device's OpenSSH client. With this title, the app used the built-in client because its configuration from the Enterprise Admin Console or from a bootstrap server hasn't loaded.

Jun follows the step that the title names. He checks his network or VPN connection and tries again, or he quits and reopens Claude Desktop.